Back from months of fieldwork, a graduate student in soil chemistry opened the research app on his lab computer and met a sign-in screen. He had two Claude logins, a personal one and one from his department, and wasn't sure which to enter.

The app was the Claude Science desktop app, which people signed in to with a Claude account. Anyone who had used it before was meant to sign in with the same Claude account as before, so the right choice was whichever login he had used in the app earlier.

That desktop app has since closed: access ended on December 16, 2026 (January 8, 2027 for Enterprise), and Claude Science is now in Claude. His saved work isn't deleted when access ends, and he can add it to Claude at claude.ai/move-claude-science.